**Q: Why would an analytics agent be harder to trust than a coding agent?**

Anthropic takes up the comparison under the heading "Data is not software" in its June 3, 2026 article "How Anthropic enables self-service data analytics with Claude". Coding, the authors write, is an open-ended solution space that rewards a model's creativity, and documentation and tests act as natural guardrails against hallucination, meaning erroneous generated output. Analytics differs on both counts. There is often only a single correct answer, drawn from a single correct source, and there is no deterministic way of proving that the answer is correct.